**A newly created session that the Console says it cannot find**

Hard-coding `default` into a trace link works only for API keys in the organization's Default workspace. When the key belongs to another workspace, the Claude Managed Agents session lives there, and the `default` link leads to a page titled "Session not found". Waiting on that page achieves nothing, as no automatic redirect follows. The way forward is its "Search workspaces" button, which finds the session. For future links, build the address as `https://platform.claude.com/workspaces/{workspace}/agents/sessions/{session_id}` using that workspace's ID.